**Worked example: implementation notes and build output that fit the demo pipeline**

An author is drafting a BUILD_PLAN.md from prompts/BUILD_PLAN_TEMPLATE.md in anthropics/riv2025-long-horizon-coding-agent-demo, the archived AWS re:Invent 2025 demo repository that no longer receives maintenance. The planned frontend uses React and Vite.

She begins with `<key_implementation_notes>`, the element for important technical decisions and constraints. The template asks her for five kinds of content there: critical implementation paths, a recommended order for building the layers, monorepo structure and build dependencies, performance considerations, and a testing strategy that spans unit, integration and e2e tests and names the tools.

Her first draft builds the full backend before anything else. That conflicts with the template, which says the demo's agent builds in phases and that notes should align with them. The order is shared types and frontend scaffold (Phase 1), CDK infrastructure with stub Lambda handlers (2a), full handlers after CI/CD deployment (2b), connection to the live API (3), then polish and tests (4). She moves shared types to the front, matching Phase 1, whose scaffold is React, Vite and Tailwind.

Next she completes the top-level `<build_output>` element, using the template's own example values:

```xml
<build_output>
  Build command: npm run build
  Output directory: dist/
  Contents: index.html, JS bundles, assets
</build_output>
```

Because her output directory is dist/, no extra remark is needed. Had she chosen another directory, the template would have her note it in this element, since the deploy-preview.yml workflow searches workspace subdirectories for dist/.